**`end_turn` arrives while a tool is still working**

An application on the Claude Messages API may receive `end_turn` even though a tool call has not produced its result yet, which can happen when async tools are in use. A loop that returns as soon as `stop_reason` differs from `tool_use` would quit at that point with the call unfinished. Switching to the SDK tool runner is no remedy, because it lacks async tool support too. What handles this situation is an async tool loop built for the purpose.

```python
# Basic exit test: unsuitable for async tools
if response.stop_reason != "tool_use":
    return response
```